**Decision guide: does Substrate Claim Status fit the task?**

Substrate Claim Status is a Claude marketplace plugin for checking healthcare claim status from within Claude. Three checks show whether it matches a piece of work.

**1. Is there a Substrate account?**
The plugin requires one. Without a Substrate account, the listing's stated condition for use is not met, whatever the task.

**2. Does the work match a listed use?**
The marketplace listing names three purposes, and each corresponds to a recognizable situation.

| Situation | Use named in the listing |
|---|---|
| Claims have stayed open as time has passed | Follow up on aging claims |
| Money is owed and has not been collected | Investigate outstanding A/R |
| Staff spend time chasing payers by hand | Reduce manual payer follow-up |

A/R stands for accounts receivable, and a payer is the party responsible for paying a claim. The third row is the listing's own statement of what the plugin is for.

**3. Which tools come with it?**
Substrate Claim Status supplies two tools, named `claim_status` and `claim_status_get`.

As an example, consider a billing team that holds a Substrate account and has a group of older unpaid claims to look into. It passes the first check because of the account and the second because following up on aging claims is a listed use. The team could check the status of those claims without leaving Claude, using a plugin whose tools are `claim_status` and `claim_status_get`.